**What's a simple way to give a multi-session Claude agent both a history and a way to roll back?**

Use git. It supplies the two things you describe: a log of what has been done and checkpoints that can be restored. Claude's latest models perform especially well at using git to track state across multiple sessions.

To put it to work, have Claude read the history whenever it starts in a fresh context window, with an instruction like this:

```text
Review progress.txt, tests.json, and the git logs.
```

Git sits alongside those two files. `tests.json` holds structured data such as test status, `progress.txt` holds freeform notes, and the repository records the work and its restore points.